After a busy afternoon, the developer of a recipe-planning app compares request volume with activity on her AWS KMS key and finds that the numbers don't match. She suspects the key isn't being used.

A mismatch is expected with Enterprise Frontier Safeguards (EFS), in beta on Claude Platform on AWS. Once a customer-managed key (one you create in AWS KMS and register with Anthropic) takes effect for the workspace, AWS CloudTrail shows `Encrypt` or `Decrypt` calls on it, but not one for each request.

The caller is what she should inspect. Every call from outside her team should show `userIdentity.invokedBy` with the value `aws-external-anthropic.amazonaws.com`, the AWS service principal that her key policy allows. Any other caller is a reason to contact the Anthropic account team.